On quiz night, a pub-trivia app sends Claude bursts of requests for new questions. When the API says the app is asking too often, the host's screen should show "one moment" rather than the generic failure notice used for everything else.

In the Claude API Rust SDK (in beta), this case is an API error whose kind is a rate limit. A guarded match arm, meaning a pattern followed by an `if` condition, singles it out. Both `ApiErrorKind` and `CallError` are imported from the `anthropic` crate root:

```rust
use anthropic::{ApiErrorKind, CallError};

match client.messages().create(params).await {
    Ok(message) => println!("{}", message.text()),
    Err(CallError::Api(error)) if error.kind() == ApiErrorKind::RateLimit => {
        eprintln!("One moment: {error}");
    }
    Err(error) => return Err(error.into()),
}
```

The SDK already retries failed requests itself. The arm tests `kind()` because error handling should never depend on the message's wording.